**Worked example: cutting twelve audit notes down to a report**

An engineer asks for an audit of the eval she uses to pick a model for a Claude API product. The auditor ends up with twelve notes and must turn them into something she can use.

**Step 1: filter by the decision.** She is choosing between models, so the auditor keeps only what affects that choice. Reporting all twelve deviations from an ideal eval would hide the important ones. Three survive.

**Step 2: rank by severity.** Two notes describe problems likely to make the numbers actively misleading. The gold (expected) answers were generated by one of the candidate models, and the ground truth is reachable by the system being tested. These go first. The third, a stale label on one case, adds noise without flipping the conclusion, so it comes last.

**Step 3: attach evidence.** The stale-label note originally read "some labels may be stale", which she could not act on. It becomes: "Case 14's expected answer looks stale - the library changed its default in v3." The other two findings get a file, function, case ID or transcript line.

**Step 4: allow for missing context.** The engineer may have generated gold answers from a model because of a deadline or as a deliberate trade-off, and eval authors nearly always know such things when auditors do not. The report presents the item as worth a second look and passes no verdict on her work.

**Step 5: suggest ongoing practices.** The auditor closes by proposing that she treat the eval as a living suite: add cases from new production failure modes, harden saturated items, and re-calibrate the judge on drift. A final suggestion is to periodically show a strong model the cases, rubric and several graded transcripts, asking where a reasonable person would dispute the label.